**Before the first usage or cost request: the credential**

A script that reads an organization's Claude API usage or cost reports needs one prerequisite, a key that begins with `sk-ant-admin`. The Claude Console is the place to get it. Keep the value out of version control entirely, load it from an environment variable, and replace it through regular rotation. This credential is called an Admin API key, and the Usage & Cost Admin API requires it.